A maintainer refreshing dependencies in anthropic-sdk-ruby notices that the lockfile now pins a newer version of the type checker. The diff looks harmless, and she asks whether it can merge as it stands. The repository's CLAUDE.md asks for more work first. Sorbet upgrades have, before, turned previously valid `.rbi` output into errors for downstream Tapioca users. The `.rbi` files are the SDK's Sorbet signatures, kept in `rbi/`, and both Sorbet and Tapioca read them.

The instruction applies whenever the lockfile's `sorbet` version moves. She runs the full type check:

```
rake typecheck
```

Then she fixes whatever it shows in `rbi/`, and those fixes go into the same pull request as the version change.